"Debugging API Errors" in skills/CLAUDE.md, the guide to the Skills Cookbook in anthropics/claude-cookbooks, is a list of five checks. The SDK version reported by `anthropic.__version__` should be `2.0.0` or later. Beta headers should be passed per-request, and the code_execution tool must be included. The response structure can be inspected with `print(response)`, and error details can be looked for in `response.stop_reason`. The guide prints the SDK version with this command:

```bash
python -c "import anthropic; print(f'SDK Version: {anthropic.__version__}')"
```